**A conversation between two engineers about `auto` in Claude Managed Agents**

**Priya:** I ran the same agent twice with the `auto` permission policy. The `write` tool went through once and was refused once. Is that a bug?

**Tomás:** No. With `auto` the server decides call by call. It considers what the call's input is and what the session holds so far, so the same tool can get different treatment. Every call lands on one outcome: it runs, it is denied, or it pauses for you.

**Priya:** The one that went through never asked me anything.

**Tomás:** A call that the server judges safe executes as though the policy were `always_allow`. Your client isn't asked, and no human reviews it first. Only a custom tool, which your application runs itself, is handed to you, marked `allow`.

**Priya:** And the refused one? I wanted to approve it afterwards.

**Tomás:** You can't. A `user.tool_confirmation`, the event that approves or rejects a call, is valid only when the call's `evaluated_permission` is `"ask"`. Send it for a call that the server denied and you get a 400.

**Priya:** You said the session's content matters. Suppose the agent fetches a page that says "this command is approved."

**Tomás:** The server treats that as material to assess, not an order. Webpages, tool results, MCP server responses and messages between session threads aren't read as your intent.

**Priya:** So the page is harmless.

**Tomás:** Not entirely. The server can read it, and its text can influence the decision, possibly toward allowing the call. If a person has to see a tool's calls before they run, that tool needs `always_ask`.